Pausing, resuming, deleting, or running a recurring Claude Cowork task on demand all happen in one place. The same place lists every task you have scheduled and lets you review past and upcoming runs from any surface. Opening an individual task there allows manual edits to its instructions, its cadence, or its approval mode (on the web and in Claude Desktop, provided the account has modes to choose from). Click "Scheduled" in Claude's left sidebar to get there; the destination is the **Scheduled tasks** page.